Every time a marine ecologist asks an AI how to improve his sampling design, the reply reads like an introductory textbook. His workaround is a long paragraph about his field sites that he pastes into each new conversation. AI Fluency for Scientists, a beta course on Claude Academy, explains the symptom: AIs tend to give generic answers unless they have context about the user's work. The section called Give AI the context and goals it needs shows what an AI needs to know to be helpful and how to make that context persist between sessions. On finishing it, he will have an AI that already knows his research, his methods and his goals, along with five experiments to try with it.